Suppose you added a Model Context Protocol (MCP) server to Claude Code for one project and now want it in all your projects or shared with your team. The existing entry can't be switched over, because scope is fixed when a server is added. Delete the old entry so that only one definition remains, then add the server again at `user` or `project` scope. For a server named `claude-code-docs` that sits at the default `local` scope, the deletion step is `claude mcp remove claude-code-docs --scope local`.